`anthropic.com/role` is the Kubernetes label that the shutdown commands select on when you upgrade self-hosted Claude Managed Agents. The commands use three values: `server`, `dispatcher`, and `sandbox`. This lookup uses the first value to get the name of the server's Deployment:

```bash
server=$(kubectl -n cma-server get deployment -l anthropic.com/role=server -o jsonpath='{.items[*].metadata.name}')
echo "$server"
```

Empty output means that you should check whether `kubectl` points to the right cluster.